A podcast network already has an agent writing show notes every morning, and it was set up with no spending limit. The developer wonders whether the recurring job has to be torn down and rebuilt to add one.

No rebuild is needed. The job is a scheduled deployment in Claude Managed Agents (beta), meaning a resource that starts agent sessions on a cron schedule, and its `budget` can be set through an update. In the Python SDK:

```python
updated_deployment = client.beta.deployments.update(
    deployment.id,
    budget={
        "type": "limit",
        "max_list_cost": {"amount": "2000", "currency": "USD"},
    },
)
print(updated_deployment.budget.max_list_cost.amount)  # 2000
```

The `amount` is a string expressed in cents, so `"2000"` means $20. The returned object exposes the value at `updated_deployment.budget.max_list_cost.amount`, which confirms the update. The cap applies to each run separately, beginning with runs started after the change.